Message threads are a Claude API feature used through `/v1/messages` with `thread`. A thread's contents (the conversation, system prompt and tools) are held in memory, encrypted under a server-managed key, never written to durable storage, and deleted no more than 1 hour after the thread's last use. Threads are eligible for neither zero data retention (Legacy ZDR or the beta Enterprise Frontier Safeguards ZDR) nor HIPAA readiness. Using them does not affect your use of other ZDR-eligible features.